A platform engineer for an insurance-quoting tool is about to script an application so that customers' Claude requests on Amazon Bedrock aren't stored. Her laptop has an old AWS CLI, and her usual role issues sessions that last one hour. She wants to fix her environment before running anything.

Requesting zero data retention (ZDR) for end customers through the AWS CLI has these prerequisites:

- AWS CLI version 2.42.0 or later.
- A role in the target AWS account that can run the setup commands.
- The `sts:GetWebIdentityToken` and `sts:TagGetWebIdentityToken` permissions on that role.
- At least one hour remaining on the AWS session.

The last item rules out her usual role, since a one-hour session has less than an hour left once it begins. She needs a role that allows sessions longer than an hour. AWS's guide to trusted access programs has the details.